**Q: Once the two translators finish in the Claude Code Migration Kit's stress test, who compares their work, and what comes out?**

A third context called the diff inspector does the comparison in `prompts/03-stress-test.md`. Before it looks, both translations, the rulebook-following one and the native one, are run through the target formatter so that style noise never reaches it. Each difference that remains becomes one row containing:

- the quoted lines from both versions;
- the rule section that the difference indicts, or the gap it exposes where the rulebook was silent;
- a verdict backed by evidence, which is one of rulebook right, native right, both defensible, or both wrong.